Written policies alone do not show how an employment team actually operates, and the setup of Anthropic's employment-legal plugin (part of the claude-for-legal repository) is built around seeing that real practice. For this reason Claude requests the company's current handbook along with recent employment documents. Together these two inputs are called the seed documents, and the plugin's `cold-start-interview` skill treats collecting them as the most important part of the interview.